The `agent_toolset_20260401` object in Claude Managed Agents, which supplies the built-in tools, has three fields. `type` is the only required one and holds the string `"agent_toolset_20260401"`. `default_config` is optional and applies to all tools. `configs` is an optional array of per-tool overrides. Both optional levels accept `enabled`, a boolean, and `permission_policy`.

```json
{
  "type": "agent_toolset_20260401",
  "default_config": { "enabled": true, "permission_policy": { "type": "auto" } },
  "configs": [{ "name": "write", "permission_policy": { "type": "always_ask" } }]
}
```